**I assume the AI Governance plugin's profile lists every major AI law, just to be thorough?**

It does the opposite. The regulatory footprint field in the practice profile template of ai-governance-legal, the AI Governance plugin in Anthropic's claude-for-legal repository, carries the instruction "Only list what actually applies". The template's examples are the EU AI Act, Colorado, BIPA, sector-specific rules, or contractual requirements only. A regime that does not reach the company stays off the list.

This field sits in the Company profile section, which has two related entries. Open regulatory matters are given as a list or marked none. External commitments cover voluntary commitments, public AI principles and transparency reports, or none if the company has made no such commitments.